**Worked example: an appointment reminder with Infobip Message**

Consider a business that wants an AI agent to remind a customer about an upcoming appointment. This example checks the job, step by step, against what the Claude Marketplace listing for Infobip Message says the product does.

*Matching the use case.* The listing says Infobip Message is built for straightforward notification and alerting, and it names appointment reminders directly. Its other examples are order confirmations, delivery updates, and one-off customer notices, so the same reasoning would apply if the business wanted to confirm an order or tell a customer about a delivery.

*Sending the reminder.* According to the listing, an agent can send messages across SMS, RCS, MMS, and Viber through a single tool call, which is one request from the agent to a tool. The business in this example wants simple, reliable delivery and does not want to manage logic specific to each channel. That is the situation the listing says the product is built for.

*Learning the outcome.* After the reminder goes out, the business may want to know whether it arrived. The listing describes the possibility of getting delivery reports back, so that the agent knows whether the message landed. A delivery report, in this sense, is information returned to the agent about whether its message reached its destination.

*The tools involved.* The agent has two Infobip Message tools available for the job: `send` and `check_status`. Those two names make up the full tool list shown for Infobip Message in the Claude Marketplace.